# Worked example: an admin checks data handling before a Claude Tag rollout

An admin is preparing to add Claude Tag, which is Claude in Slack, to an engineering workspace, with sessions in a self-hosted environment. Before inviting anyone, she works through three checks.

**Organization settings.** She first confirms that the product is available to her organization. Claude Tag isn't offered to organizations with a customer-managed encryption (CMEK) policy. It also isn't offered to those with the HIPAA configuration applied to Claude Code (local mode) and Cowork (local mode), or to those with Zero Data Retention (ZDR) enabled, the last because Claude Tag retains channel memory and session transcripts. Her organization has none of these settings, so she continues.

**Session isolation.** Her runners were drafted with a common disk for all sessions. She removes the shared disk and gives every session its own container. Had sessions shared a container or a disk, each could have read and altered the others' local copies of transcripts and memory, including memory that came from private channels and group DMs.

**Direct messages.** A teammate asks whether messaging Claude privately uses the same service accounts that Claude acts under in channels. For him the answer is no. He has connected a Claude account, so his one-to-one DMs run on his own claude.ai account. The admin adds to her rollout notes that this applies only to one-to-one DMs from members with a connected Claude account.